**Q: I have telemetry switched off and connect straight to the Anthropic API. My understanding is that auto mode in Claude Code now uses the server-side classifier in my setup unless I say otherwise. Did I get that right?**

You did. Claude Code 2.1.282 changed auto mode, one of Claude Code's permission modes, to use the server-side classifier by default under those two conditions: the connection goes directly to the Anthropic API, and telemetry is off. It is a default, and you can opt out by setting `CLAUDE_CODE_AUTO_MODE_SERVER` to `0`:

```bash
CLAUDE_CODE_AUTO_MODE_SERVER=0 claude
```